**`tool_use_id` in a late result**

The `tool_use_id` field ties a late result to its call in the Claude API's async tools. After a slow call has been answered with `"status": "running"`, the application reuses that call's ID in a new `tool_result` block in its next `user` message. Below, `toolu_02` is Claude's call to the wait tool and `toolu_01` is the slow call. The second block has no `status` because a final result needs none.

```json
{
  "role": "user",
  "content": [
    { "type": "tool_result", "tool_use_id": "toolu_02", "content": "A result arrived." },
    {
      "type": "tool_result",
      "tool_use_id": "toolu_01",
      "content": "227 passed, 1 failed: test_login"
    }
  ]
}
```